**Reading and changing a Zoom Docs file's general access setting**

Checking or updating the general access setting of a Zoom Docs file takes one path and two HTTP methods. A GET request reads the setting, and a PATCH request changes it:

```
GET https://api.zoom.us/v2/docs/files/{fileId}/general_access_setting
PATCH https://api.zoom.us/v2/docs/files/{fileId}/general_access_setting
```

The Zoom Docs API inventory kept by the Zoom plugin in Anthropic's knowledge-work-plugins repository gives the read the operation ID `GetFileGeneralAccess` and the update the operation ID `ModifyFileGeneralAccess`.